**Getting a parsed array of numbers from Claude with Zod**

The goal here is a value such as `[2, 3, 5]` available as `message.parsed_output?.primes`, already parsed from the model's JSON output. In the Anthropic TypeScript SDK, the shape is described with `z` from `zod/v4`, and the request to `claude-sonnet-5-6` is sent with `client.messages.parse()`. The schema reaches the request through `output_config.format`, wrapped by a helper from `@anthropic-ai/sdk/helpers/zod` called `zodOutputFormat`.

```ts
import Anthropic from '@anthropic-ai/sdk';
import { z } from 'zod/v4';
import { zodOutputFormat } from '@anthropic-ai/sdk/helpers/zod';

const client = new Anthropic();
const NumbersResponse = z.object({ primes: z.array(z.number()) });

const message = await client.messages.parse({
  model: 'claude-sonnet-5-6',
  max_tokens: 1024,
  messages: [{ role: 'user', content: 'What are the first 3 prime numbers?' }],
  output_config: { format: zodOutputFormat(NumbersResponse) },
});

const primes = message.parsed_output?.primes;
```